**Q: Where do I sign up for self-hosted Claude Managed Agents? I think another team at my company may already be using it.**

Access to self-hosted Claude Managed Agents is requested through your Anthropic account team, so contact them if you don't have it yet.

Since another team may already use it, check your Claude Console organizations first. If you belong to an organization that already has access, sign in to the Claude Console at https://platform.claude.com and switch to that organization. Then reload the documentation page for self-hosted Claude Managed Agents that you were viewing. If none of your organizations has access, the account team is the route.